**I'm new to plugins. How does the Asana plugin for Claude Code get access to what's in my workspace?**

It authenticates with OAuth, using your Asana account. The plugin's listing in the Claude plugin marketplace describes this as giving secure access to your workspace data. The OAuth app involved is one that you supply: the Asana plugin requires a one-time setup of your own Asana OAuth app, and the command to run after installing is `/asana-setup`. With your Asana account connected, you can work with the workspace from Claude Code in natural language.